While filling in a deployment template for Claude Code's self-hosted orchestrator (public beta, Team and Enterprise plans), Adaeze meets five blank options about source control and asks what belongs in them. Nothing does: they configure the SCM connector, a link from the orchestrator to Anthropic's control plane that isn't available, so all five stay unset.

- `--scm-connector-host <host[:port]>`: the GitHub Enterprise Server hostname, with port `443` by default.
- `--scm-connector-id <n>`: the numeric ID of the organization's GitHub Enterprise Server connection, required with the host flag.
- `--scm-connector-provider <slug>`: defaults to `ghe` and must match `^[a-z0-9-]{1,32}$`.
- `--scm-connector-ca-file <path>`: an extra PEM CA bundle for TLS to that host.
- `--scm-connector-host-rewrite <from>=<to_host:to_port>`: for end-to-end testing only. It redirects the TCP connection while keeping the Host header and TLS SNI as the connector host.